A bike-rental shop's nightly bot closes out bookings in a desktop till program. It was built on Claude Sonnet 4, and its developer is looking for a model that takes the same tool version so the screen-handling code can stay.

The bot uses `computer_20250124`, a beta version of Claude's computer use tool (screenshots plus mouse and keyboard control), which needs the `computer-use-2025-01-24` header on every request. Five models go with that version: Claude Haiku 4.5, Claude Sonnet 4.5, Claude Sonnet 4, Claude Opus 4.1 and Claude Opus 4. The last four are retired on Anthropic-operated platforms, which leaves Claude Haiku 4.5 as the choice there. The developer changes the model and keeps both the tool version and the header.

Had the shop been on a partner-operated platform, the dates would need a separate check, because those platforms set their own retirement schedules.